**Can I just paste all my users' posts into one Claude prompt separated by newlines, or do they need labels?**

Give each post a label. In the batch content moderation pattern for the Claude API, where several messages share one prompt, every message is wrapped in an XML-like tag that carries its index as an ID. In Python:

```python
messages = ["Great thread, thanks!", "It is a great time to invest in gold!"]
messages_str = "\n".join(
    [f"<message id={idx}>{msg}</message>" for idx, msg in enumerate(messages)]
)
```

The joined string then goes inside `<messages>` tags in the prompt:

```
<messages>
<message id=0>Great thread, thanks!</message>
<message id=1>It is a great time to invest in gold!</message>
</messages>
```

Those IDs matter later. You ask Claude to identify each flagged message by its `id`, which corresponds to the message's position in the batch, so your code can match every violation to the original post.